Programmatic tool calling occupies the fourth and last place in the suggested starting order for a high-volume agent on Claude Platform, after prompt caching, tool search and context editing. It is the approach in which Claude writes one script of tool calls that Anthropic's code execution sandbox runs, so it fits chains of calls that can run as a single script. Consider it on noticing repetitive chains of small tool calls that could run as a single batch.